**A mistake to avoid: fetching the Okta token once at startup**

Requesting one Okta token when a process starts, storing it in a variable and returning it forever is the wrong design for Workload Identity Federation to the Claude API. The Anthropic access token obtained in the exchange is short-lived, and as each one approaches expiry the Anthropic SDK goes back to the function it was given and asks for an identity token again. That function is the token provider, and it should hand back a new Okta token each time. This applies in SDK languages where the identity token option accepts a provider, such as `identity_token_provider` in Python.